An invalid request format gives the Claude API error type `"invalid_request_error"`, and an invalid API key gives `"authentication_error"`. Too many requests or a monthly spend cap produce `"rate_limit_error"`, while a temporarily overloaded API produces `"overloaded_error"`. In the Claude SDKs, these strings are among the values returned by the `.type` field on `APIStatusError` subclasses, which Java exposes as `.errorType()` and Go as `.Type()`.